**Removed from a group, but the role stayed**

During a migration from Okta to Microsoft Entra, Gareth removes a project manager from the Okta directory, expecting her elevated role in Claude to go away. It doesn't. Her email address is in the Entra directory too, in a group mapped to the same role.

Claude centralized management identifies a person by email address, so the same address in two directories is one person. A directory is the set of users and groups that an identity provider (a single sign-on application) syncs through SCIM. The person gets the highest matching role in the mappings table, whichever directory grants it. Removing them from one directory doesn't remove a role the other still grants.

Gareth has to end the grant on the Entra side as well. Multiple identity providers are in beta for parent organizations enrolled in centralized management, on Enterprise plans and Claude Platform.